`phone:master` carries Zoom Phone's call control and policy APIs, according to the classic OAuth scopes reference in the Zoom plugin for Claude. Blocking entries include "Create a blocked list", "List blocked lists", and listing or deleting an extension's inbound block rules. The scope covers updating outbound calling countries or regions at account and user level, and managing outbound calling exception rules at user, site and common area level. Customized outbound caller ID numbers, monitoring groups and phone roles are included, as are "Update account policy" and "Update user policy".